Typing commands one by one as they come to mind is an engineer's habit at a moving company. Today's job is fixing the address of a Helm-installed Claude Enterprise MCP tunnel whose server certificate the setup component issues, and that habit carries a risk.

Once the stored domain is removed, new pods can't start until setup passes. So unless you use Argo CD, first write out the `helm upgrade` command, with `--set setup.force=true`, and leave it unexecuted. Then remove the domain:

```bash
kubectl -n mcp-tunnel patch secret mcp-tunnel -p '{"data":{"tunnel-domain":null}}'
```

Run the prepared upgrade immediately afterward. On Argo CD, immediately start a full sync with no `setup.force`. Swap in your own install name if it isn't `mcp-tunnel`. Research preview tunnels follow this only on release 3.0.0 or later.